The compiler deny rules in the Claude Code Migration Kit's `settings.json` come with an exception. If the target language's typecheck is cheap, as with `tsc` or `go vet`, the kit advises deleting those rules and running the typechecker inside the translation loop. It states the principle as "every referee has a price, and the price decides its position," where a referee is a check such as a compiler or typechecker.